Transaction Ledger is a TRES Finance report in the Transaction Reports category, requested with the API type `BASIC_RAW_TRANSACTIONS`. Its Excel export has a single tab, raw_data. The TRES Finance report catalog, part of the tres-report-advisor skill in the TRES Finance plugin for Claude Code, calls it the lightest and fastest transaction export. Any filters applied in the UI before export are respected, so the exported file reflects that filtered view.